A facilities team relies on a skill whose Windows batch file needs its original line endings. Each time a staff member uploads it to Claude Desktop, the saved copy comes out altered, and the administrator, Hana, wants everyone to have a working version without switching off the check on user uploads.

In Claude Desktop on third-party (3P), skill scanning rewrites characters such as Windows line endings, curly quotes and no-break spaces in skills that get **Pass** or **Caution**, with no exemptions. Hana's route is to put the skill inside a plugin, a bundle that can carry skills, and deliver it from her organization's plugin marketplace or its organization plugins directory. Claude Desktop neither scans those plugins nor changes their files, so the batch file arrives intact. Because no scan will look at it, Hana should read through the skill's files herself before distributing it.